Ingrid, a research software engineer, leaves jobs running overnight and once returned to find them interrupted because her sign-in had lapsed. She also tends to forget which approval mode her terminal is in, and tests it by trying a command.

Claude Code 2.1.203, released July 7, 2026, added a signal for each problem. The first was a warning when the login is about to expire, so that the user can re-authenticate before background sessions are interrupted. When Ingrid sees that warning, she signs in again before leaving her background sessions for the night.

The second was a grey ⏸ badge in the footer, shown when Claude Code is in manual permission mode, which makes the active mode always visible. A glance at the footer tells her that manual mode is on.